Logging Claude Code in to claude.ai without a browser is possible when an OAuth refresh token is at hand, because `claude auth login` can exchange it directly. Two environment variables are needed. The token goes in `CLAUDE_CODE_OAUTH_REFRESH_TOKEN`, and the scopes it was issued with go in `CLAUDE_CODE_OAUTH_SCOPES`, separated by spaces, such as `"user:profile user:inference user:sessions:claude_code"`. Neither takes effect from project or local settings. Reusing the same refresh token for a second login won't work, since the first exchange replaces it.